Context awareness means that a model keeps track of its remaining context window throughout a conversation. On the Claude API it is limited to Claude Sonnet 4.5 (retired on Anthropic-operated platforms) and Claude Haiku 4.5. With it, these two models can manage a long-running task against the space still available, where they would otherwise have to guess the number of tokens left.